**Daytona deployment of a Claude Agent SDK agent**

Daytona can host the Python Claude Agent SDK research agent from the Claude Cookbook notebook "Hosting your agent", using the image that `hosting/Dockerfile` defines. Import two names from `daytona`, create a sandbox from the `research-agent` image, and execute the entrypoint with `serve`:

```python
from daytona import Daytona, CreateSandboxFromImageParams
sbx = Daytona().create(CreateSandboxFromImageParams(image="research-agent"))
sbx.process.exec("./hosting/entrypoint.sh serve")
```

Port 8000 is exposed and you get a URL. For session persistence, mount something at `/data`.